A finance department head asked his whole team to set web fetching to **Blocked** in their own settings, assuming that this keeps Claude off the internet. In Claude Desktop on third-party (3P), that home-made rule doesn't hold. A user's Web Search or Web Fetch setting is a preference that the user can change back at any time. **Blocked** also removes only that tool: shell commands and browser tools still reach whatever the configuration allows.

A restriction for everyone comes from the administrator, who lists the web tools in the `disabledBuiltinTools` configuration key:

```json
["WebSearch", "WebFetch"]
```

A tool listed this way has no row for users to change. The exception is Web Fetch routed through the organization's own MCP server, which the `"WebFetch"` entry doesn't remove.